**Null rules for `user` and `workspace_id` in local session objects**

The `user` object on a Compliance API local session (a Claude Enterprise session run on a user's machine) holds `id` and `email_address`. `user.id` is always set, and it stays after the account is deleted. `user.email_address` is `null` in two cases: the account has been deleted, or the user is no longer a member of an organization that the key can read. Separately, `workspace_id` is `null` when the session had no associated workspace.

```json
"workspace_id": null,
"user": {
  "id": "user_01HqRsTuVwXyZaBcDeFgHiJk",
  "email_address": null
}
```